**One app, several Claude platforms, one status for credential trouble**

A team that reaches Claude through more than one platform has different secrets to inspect when sign-in to the API fails. With an API key, they look for expiry, revocation or a malformed value. Through Claude Platform on AWS, the suspects extend to AWS credentials and the SigV4 signature. Through Claude Models on Google Cloud (Anthropic managed), Google Cloud credentials may be the problem. All of these can surface as HTTP 401, whose error type is `authentication_error`.